`workspace_created_incomplete`, from an Admin API workspace create request under Enterprise Frontier Safeguards (beta) on Claude Platform, comes with a message that you should follow in place of resending the create. Usually the message tells you to update the workspace given in `error.details.workspace_id`. Organizations with Legacy Zero Data Retention (ZDR) are an exception: when their message says to update the workspace, they archive it and create a new one.